**Does the privacy-legal use-case-triage skill check mandatory assessment triggers from a built-in list, or is Claude supposed to look them up each time?**

Claude is told to research them. For each regime under `## Regulatory footprint` in `~/.claude/plugins/config/claude-for-legal/privacy-legal/CLAUDE.md`, the skill in Anthropic's claude-for-legal repository directs Claude to find the currently operative mandatory privacy or data-protection assessment triggers. It must cite the controlling statute, regulation or regulator guidance with pinpoint references and note effective dates. The skill explicitly warns against relying on a static checklist, because national and state regulators publish and update their trigger lists regularly. Where the answer is uncertain, Claude should flag it for attorney verification rather than guess.